**Will pre-counting every prompt add a line to our Anthropic invoice?**

*We're about to put a token check in front of each Claude call, and my manager wants to know what that adds to the bill.*

It adds nothing. The Claude API's token counting endpoint, `messages/count_tokens`, which reports how many input tokens a message contains before you send it, is free to use. What you do need to plan around is throughput. Counting calls are subject to a rate limit measured in requests per minute (RPM), and your usage tier sets the number: 5,000 on Start, 10,000 on Build and 20,000 on Scale. If a check in front of every call would exceed your tier's allowance, you can request higher limits.